**Iterating on a plugin's MCP server without the 15-minute wait**

*Q: I'm building a Claude Code plugin with a stdio MCP server. After each crash, the next session skips it and says "edit the plugin config to retry now". What kind of edit counts?*

Change the server's `command`, `args`, or `env`. Make the edit in the plugin's `.mcp.json` or `plugin.json`. Claude Code normally skips a plugin's stdio MCP server when a connection to it failed less than 15 minutes before, and changing one of those three fields gets you a new attempt sooner.

The attempt happens in the next session or `claude -p` run that loads the changed entry, so start a new one after saving. If the server fails again, Claude Code reports that attempt's error instead of the skip message.